A programmer at a public library had written three small functions: one to look up a book, one to renew a loan, and one to list branch hours. She did not want to write rules for deciding which function a patron's message called for. Claude's tool use, as Anthropic described it for the Claude 3 models on May 30, 2024, handles that step. Tool use enables Claude to interact with external tools and APIs, and it works in a set order. First, the developer defines a toolset for Claude, which here would be the three functions. Next, the request is specified in natural language. Claude then selects the appropriate tool to fulfill the task and, when appropriate, executes the corresponding action.